Before writing any automation, an architect at a solar-panel quoting service sketches the layout: one registration of the identity provider, shared by the privileged job that manages configuration and by the everyday jobs that call Claude. Later edits to that registration should come from code.

Sharing would block those edits. In Workload Identity Federation (WIF) on Claude Platform, the registration is a federation issuer (`fdis_...`), and federation rules bind it to service accounts. An OAuth caller cannot update an issuer that backs a rule whose `oauth_scope` is anything other than `workspace:developer` or `workspace:inference`, such as `org:admin` or `workspace:manage_tunnels`.

The better layout registers a dedicated issuer for the bootstrap rule, the one behind the workload that manages WIF. The issuers behind workspace-scoped rules then stay updatable through the Admin API, with `POST` on `/v1/organizations/federation_issuers/{issuer_id}`.